Every request through Marta's reverse proxy to the MCP Inspector comes back `403`, while opening it directly on `localhost` works. Her proxy rewrites the `Host` header to `inspector.internal`.

The MCP Inspector web backend checks the `Host` header and answers `403` to any value it does not accept. Some values always pass: `localhost` and `*.localhost`, IPv4 and bracketed IPv6 literals, the bind host (unless it is a wildcard), and the hostname of every entry in `ALLOWED_ORIGINS`, the origin allow-list. `inspector.internal` matches none of these.

For a reverse proxy that rewrites `Host`, the extra hostnames go in `MCP_INSPECTOR_ALLOWED_HOSTS`, separated by commas:

```bash
MCP_INSPECTOR_ALLOWED_HOSTS="inspector.internal,tools.internal" mcp-inspector --web
```

Marta writes bare hostnames, since an entry with a scheme, port, path, wildcard or whitespace is dropped with a warning.